**Checklist for reading long agent transcripts**

*Reviewing our longest agent runs on Claude Fable 5.2. What am I looking for?*

Mark every place where Claude Fable 5.2 does one of these five things:

- It stops early, ending a turn before the work is done.
- It asks for an approval that it doesn't need.
- It goes quiet during a long turn.
- It delegates more than the task needs, for example by starting extra subagents.
- It adds to existing code where you wanted that code restructured.

This review is the third step of the recommended migration order, after you sweep effort levels and audit the prompts and harness text you carried over. Your notes then decide which fixes to apply, since each fix should answer a behavior you saw in these long agentic tasks.